Lucia, a research assistant, has finished editing a notebook for Anthropic's Claude examples and is about to save the change to Git. She wants the list of checks to run first, and she needs to know whether any of them call for an API key.

The CONTRIBUTING.md of the Claude Cookbooks (anthropics/claude-cookbooks) lists three quality checks to run before committing. Two use ruff, a Python linter and formatter, and one runs the repository's notebook validation script:

```bash
uv run ruff check skills/ --fix
uv run ruff format skills/
uv run python scripts/validate_notebooks.py
```

Testing notebook execution is a separate step. It is optional and requires an API key. It uses nbconvert to execute a notebook:

```bash
uv run jupyter nbconvert --to notebook \
  --execute skills/classification/guide.ipynb \
  --ExecutePreprocessor.kernel_name=python3 \
  --output test_output.ipynb
```

Lucia would replace the path after `--execute` with her own notebook's path.